**`otp` and `fed`: the two values of `amr`**

`otp` and `fed` are the values that the `amr` claim can hold in an ID token from signing in with Claude, a Beta Service. The claim is an array with exactly one value describing how the person signed in to Claude.

- `otp`: an emailed sign-in link, a sign-in code, or an organization invite link.
- `fed`: Google, Apple, Microsoft, or single sign-on.

In any other case, the ID token has no `amr` claim.